**`client.beta.sessions.events.send`: a minimal allow in Python**

`client.beta.sessions.events.send` in the Python SDK posts events to a Claude Managed Agents (beta) session. Given a `user.tool_confirmation` event, it allows a tool call that paused with `evaluated_permission` set to `"ask"`:

```python
client.beta.sessions.events.send(
    "sesn_011CZkZAtmR3yMPDzynEDxu7",
    events=[
        {
            "type": "user.tool_confirmation",
            "tool_use_id": "sevt_011CZkZbMpR8aS3Wtv5Yq2Ln",
            "result": "allow",
        },
    ],
)
```

The first argument is the session ID. To deny instead, call the same method with `"result": "deny"` and add a `"deny_message"` giving the reason.